Earlier models are an exception to the **Manual** mode shell command review of Claude Desktop on 3P with Amazon Bedrock (19.39161.1 or later). The group consists of the Claude 3 models (including 3.5 and 3.7), Claude Opus 4 and 4.1, and Claude Sonnet 4 and 4.5. On these models, Claude's main conversation doesn't ask the inference provider for the review and sends no session details for it, so `builtinToolPolicy` decides on every command.